**Worked example: finding a minimum Anthropic Python SDK version**

A team is writing a shared Python library on top of the Anthropic Python SDK. Different parts of the library need the Foundry SDK, Effort, Autocompaction, the web fetch tool, a raw JSON schema passed to `messages.stream()`, and caching controls. Which SDK version is the earliest that contains all of them?

**Step 1: date each requirement.**

- The 1 hour TTL (time to live) cache control became generally available in 0.64.0 (2025-08-13).
- The `web_fetch_20250910` tool was added in 0.67.0 (2025-09-10). Earlier tools were already present by then: `text_editor_20250429` from 0.53.0 (2025-06-09), `text_editor_20250728` from 0.61.0 (2025-08-05), and `code-execution-2025-08-26` from 0.65.0 (2025-09-02).
- The Foundry SDK was added in 0.74.0 (2025-11-18).
- Effort and Autocompaction came in 0.75.0 (2025-11-24), which also added advanced tool use features and Computer Use v5.
- `messages.stream()` began accepting a raw JSON schema in 0.76.0 (2026-01-13), the release that also added binary request streaming.
- Top-level cache control, also called automatic caching, was added in 0.83.0 (2026-02-19).

**Step 2: take the maximum.**

```python
needs = {
    "1 hour TTL cache control (GA)": (0, 64, 0),
    "web_fetch_20250910": (0, 67, 0),
    "Foundry SDK": (0, 74, 0),
    "Effort, Autocompaction": (0, 75, 0),
    "raw JSON schema in messages.stream()": (0, 76, 0),
    "top-level cache control": (0, 83, 0),
}
print(max(needs.values()))  # (0, 83, 0)
```

**Step 3: see what drives the result.** Automatic caching sets the floor at 0.83.0. If the library needed only the 1 hour TTL cache control and not the top-level form, the floor would drop to 0.76.0, set by the raw JSON schema requirement.